Two different times are attached to a Claude Managed Agents webhook: the moment something happened to a resource, and the moment Anthropic tried to POST the news to an endpoint. A developer who wants the time of the delivery attempt reads the `webhook-timestamp` header on the request. One who wants to know when the event itself took place, for instance when a session went idle, reads the payload's JSON body, where a value like `2026-03-18T14:05:22Z` sits in the top-level field `created_at`.